Premature check-ins are moments when Claude Sonnet 5.5 hands control back to the user before an agentic coding task is done. They sometimes occur at `low` and `medium` effort and take three typical forms: a pause to confirm a plan, a question the model could have answered itself, and a stop after one part of a multipart task to ask whether to go on. Raising the effort level, which governs how much the model thinks, is the first fix to try.